Someone on a customer-support software team deletes a review response from S3, then notices it is still listed among the object versions. A colleague, meanwhile, wants to see what a case looked like before it was replaced.

Both observations come from how the Enterprise Frontier Safeguards (EFS) bucket is configured. The CloudFormation template enables versioning, and a review file (a case, summary, notice or response) that expires, is replaced or is deleted becomes a noncurrent version. It remains for `ReviewExpiryDays` again, the same number of days that governs the current file, 2555 by default. Summaries are the exception and last at most 3 days in that state.

The colleague can therefore read the earlier case, given `s3:GetObjectVersion` and `s3:ListBucketVersions` on top of normal read permissions. Getting rid of the response immediately takes deleting every one of its versions.